**We archived a workspace last week, and now my script gets a 400 when it tries to change a service account's role in it. Bug on my side?**

The archiving alone explains a 400. On the Claude API, the Update Service Account Workspace Member endpoint (`POST /v1/organizations/workspaces/{workspace_id}/service_accounts/{service_account_id}`) returns HTTP 400 when `workspace_id` points to an archived workspace, so a correctly written request still fails there. If your script loops over many workspaces, skip the archived ones. It is worth filtering out archived service accounts as well, because the same endpoint rejects updates to those.